**`auth_time` and `amr`: the when and how of a Claude login**

`auth_time` records the time the person last authenticated to Claude, and `amr` records the method, in ID tokens from signing in with Claude (Beta Service). `amr` is an array with one value. `otp` stands for an emailed sign-in link, a sign-in code, or an organization invite link. `fed` stands for Google, Apple, Microsoft, or single sign-on. In any other case, `amr` is absent.